**Q: My big Skills job failed with `Error: Request exceeds token limit`. I'm guessing the fix is to split the work up rather than send it as one request?**

That is one of the two remedies that the Claude Skills Cookbook recommends. Its troubleshooting entry "Token Limit Exceeded" advises you to break large operations into smaller chunks or to use progressive disclosure.

Progressive disclosure is the cookbook's term for the way Skills load: in stages and only when needed, which keeps token usage down. It appears both among the key features of the cookbook and as the first of its performance tips. So when a request made with Claude's Skills exceeds the token limit, the cookbook's options are smaller pieces of work or staged loading.